It is Dmitri's first day with a C++ project that must connect a Linux program to a live video session for a chess club. He wants the shortest correct order of calls.

The Zoom plugin's SDK architecture guide, in anthropics/knowledge-work-plugins, lays out a session-join pattern for the Zoom Video SDK for Linux. First he creates the SDK with `CreateZoomVideoSDKObj()`. Next he registers a delegate, a class derived from `IZoomVideoSDKDelegate` through which the SDK delivers events as callbacks. Then he fills in a `ZoomVideoSDKSessionContext` and joins:

```cpp
IZoomVideoSDK* sdk = CreateZoomVideoSDKObj();
sdk->addListener(new MyDelegate());

ZoomVideoSDKSessionContext ctx;
ctx.sessionName = "my-session";
ctx.userName = "Linux Bot";
ctx.token = "jwt-token";

IZoomVideoSDKSession* session = sdk->joinSession(ctx);
```

The call `sdk->joinSession(ctx)` returns an `IZoomVideoSDKSession*`. In this order, the listener is in place before the join is made.